Filling in the workspace ID argument looked like the natural move to an engineer at a spreadsheet-assistant startup. He needed each client's Claude calls on Amazon Bedrock tied to that client's project, so he put the project ID there.

For Enterprise Frontier Safeguards (EFS), which keeps retained prompts and responses in customer-controlled storage, that argument doesn't name the project. The Anthropic SDK's `bedrock-runtime` client calls `InvokeModel`, and `InvokeModel` takes the project ID in the `X-Amzn-Bedrock-ProjectIdentifier` header. The mistake is easy to miss, because a request that names no project can be served without EFS and with no error. With the latest SDK version and its Bedrock package installed, the Python call sets the header itself:

```python
from anthropic import AnthropicBedrock

client = AnthropicBedrock(aws_region="us-east-1")

message = client.messages.create(
    model="us.anthropic.claude-fable-5-2",
    max_tokens=128,
    messages=[{"role": "user", "content": "Explain a pivot table"}],
    user_profile_id="uprof_011CZkZCu8hGbp5mYRQgUmz9",
    extra_headers={"X-Amzn-Bedrock-ProjectIdentifier": "proj_abc123def456"},
)
```